Medium freedom in an Agent Skill means handing Claude pseudocode or a script with parameters. Three conditions point to it: a preferred pattern exists, some variation is acceptable, and configuration affects behavior. A report instruction can say "Use this template and customize as needed" and then show a Python template:

```python
def generate_report(data, format="markdown", include_charts=True):
    # Process data
    # Generate output in specified format
    # Optionally include visualizations
```

The function sets the pattern, and its parameters leave room for adjustment.